**Q: Solo equivalents of "board memo" and "reserve methodology" in the litigation-legal plugin?**

"Board memo" becomes "client update letter." "Reserve methodology" depends on which side you represent: it is a "case-value read" for plaintiff work and an "exposure read" for defense work. These mappings come from the cold-start-interview skill in the litigation-legal plugin (anthropics/claude-for-legal), which writes a lawyer's practice profile from a template. Some template sections use vocabulary that only fits in-house counsel, and for a user in the `solo` role Claude either drops such a section or translates its terms into these solo concepts.